**Q: I'd like a Claude Code hook that runs when one particular subagent finishes, a reviewer that ships in a plugin. What goes in the matcher?**

Use the `SubagentStop` hook event, whose matcher filters on agent type. `SubagentStart` matches on the same field and takes the same values: `general-purpose`, `Explore`, `Plan`, custom agent names, or plugin-scoped names.

For your case, write the plugin-scoped form, such as `^my-plugin:reviewer$`. The colon isn't an exact-match character, so Claude Code evaluates a matcher that contains it as an unanchored JavaScript regular expression. The `^` and `$` make it match the whole agent type.

A custom name such as `code-reviewer` has only letters and a hyphen, so it's an exact string and matches only that agent type.